**Q: What values can `cacheScope` take in MCP's discover result? I've done plenty of HTTP caching, so an analogy is welcome.**

There are exactly two: `"public"` and `"private"`. In Model Context Protocol (MCP) version 2026-07-28, `cacheScope` is a required field of `DiscoverResult`, the server's answer to `server/discover`, and it states the intended scope of the cached response. The HTTP comparison is direct: the pair corresponds to `Cache-Control: public` and `Cache-Control: private`. A `"public"` result may be served across authorization contexts, whereas a `"private"` one stays within a single context. The field sits beside `ttlMs`, which covers how long a result may be cached, while `cacheScope` covers how widely it may be reused.